**Calling `runner.addTools()` and `runner.removeTools()` (Anthropic TypeScript SDK)**

`addTools()` and `removeTools()` are called on a `BetaToolRunner`, typically inside the `for await` loop over its messages. They need the `inline-tools-2026-09-15` beta, and the runner doesn't add it for you, so list it in `betas` at creation. Here `readFileTool`, `queryDatabaseTool` and `database` are your own objects.

```ts
const runner = anthropic.beta.messages.toolRunner({
  model: 'claude-sonnet-5-6',
  max_tokens: 1000,
  betas: ['inline-tools-2026-09-15'],
  messages: [{ role: 'user', content: 'How many orders shipped late last week?' }],
  tools: [readFileTool],
});

for await (const message of runner) {
  if (database.justConnected()) {
    runner.addTools(queryDatabaseTool);
  }
  if (database.justDisconnected()) {
    runner.removeTools(queryDatabaseTool);
  }
}
```